**Troubleshooting: a Claude model migration fails, or costs more than before**

These entries apply to a Claude API app being moved from an older model and prompt to a current Claude model, with an eval available to score quality.

*Symptom: every candidate model rejects the request.* Look at the thinking configuration carried over from the old app. In a measured migration, a legacy setting written in a dated budget-tokens shape was refused at the field level by all current models, a result verified with probes. The fix was to re-author that setting, and nothing could be compared until that was done.

*Symptom: requests succeed, but spending is up.* The thinking configuration is a suspect here too. Its period-correct form, which does run on every model, inflated cost in the measured migration instead of crashing. This failure is worse than a rejection, because no error forces anyone to notice it.

*Symptom: the newer model ranks below expectations, or costs more.* Read the prompt for old scaffolding. Current Claude models take such legacy instructions more literally than the older model did, so a comparison run under a dated prompt can put models in the wrong order and can raise cost.

*Remedy for all three.* Audit the prompt, and check each request parameter against the current API surface, before taking any measurement you intend to keep. Stale prompt text and legacy parameters contaminate every comparison that follows them. The audit is inexpensive and needs to be done only once, and the later model and effort comparisons are less noisy because of it.